A platform engineer named Tomasz inherits a Claude Code settings file from a colleague. Two blocks in it both seem to concern add-ons, and he can't tell whether one of them is redundant.

Neither is redundant, because the two keys declare different things. `enabledPlugins` states which plugins should be on. `extraKnownMarketplaces` states which marketplaces should exist, a marketplace being a place that plugins are installed from. When Tomasz wants to switch a particular plugin on or off, he edits `enabledPlugins`. When the question is which marketplaces Claude Code should have, he looks at `extraKnownMarketplaces`.

Both keys are declarations in settings, which is only the first of three stages. Claude Code still has to fetch a plugin to disk under `~/.claude/plugins/`, and a running session still has to load it, before Tomasz can use it.